**Q: Which features do I lose in Claude Code if I turn on Code Mode? I use Remote Control and Claude in Chrome quite a bit.**

You lose both of those. Code Mode is Claude Code's experimental feature in which Claude writes JavaScript that makes several tool calls in one step, and with it on you can't use these four features:

* Remote Control
* Claude in Chrome
* Computer use
* MCP events

Connectors are limited as well: you can't use file transfers to send files. Code Mode is off by default, so check whether your task depends on any of these before you turn it on.